**Session tool runner: languages and duties**

Available in the Python, TypeScript and Go SDKs, the session tool runner executes Claude Managed Agents custom tool calls on your application's behalf. It skips calls that were denied or have closed, serves subagents, reconnects, and retries its sends. Approvals remain your job: your own event loop still allows or denies each `ask`. Move to the latest SDK before setting `auto` or `always_ask` on a tool the runner serves, since an older one can run even a denied call.